**Two checks when the first request is refused**

A board-game publisher's rules-explainer bot runs as a service account in Google Cloud. Its first request to Claude comes back with a permission error, and the developer is tempted to grant the account broad access to see what sticks.

Claude Models on Google Cloud (Anthropic managed) calls for two narrower checks. First, `claude.googleapis.com` must be enabled on the project being called. Second, the caller must hold `roles/claude.user` or `roles/claude.admin` on that same project; `roles/claude.viewer` is read-only. This command grants the service account the user role, which includes sending messages:

```bash
gcloud projects add-iam-policy-binding my-project-id \
  --member="serviceAccount:my-app@my-project-id.iam.gserviceaccount.com" \
  --role="roles/claude.user"
```

The project ID and account name are placeholders. If the error persists right afterward, the developer should wait briefly and retry, since a new grant or a newly enabled service can take a moment to apply.